Scribd, Inc. was expanding its use of Claude-generated descriptions across its user-generated platforms at the time of Anthropic's case study. Descriptions on document pages had already produced a reported 7% increase in viewers who signed up and subscribed, and the company had seen similar improvements after incorporating them into recommendations on its homepage. It was preparing to integrate the descriptions into search results.